Halfway through a daytime update, the engineer for a school district's timetable assistant has a replacement proxy running beside the old one, with `mcp-proxy listening` in its log. He needs to bring the rest of the replacement online and know whether it connected.

He is following the no-gap method for a Claude Enterprise MCP tunnel on one Docker Compose host, in which a second Compose project starts before the first stops. The shell variable `NEW` already holds the second project's name. In that same shell, he starts the new tunnel client:

```bash
docker compose -p "${NEW:?}" up -d && sleep 5 && docker compose -p "$NEW" logs tunnel-client
```

The log must pass two checks. It must show `relay authenticated`, and it must contain no `at capacity` line. Only then does he go on to test the new project with tool calls. If either check fails, he removes the new project before retrying.